A developer's network troubleshooting agent runs a chain of diagnostics. She wants Claude to weigh each ping or trace result before picking the next check, so she has been inserting a fake user message, "Consider that output," after every result to provoke more reasoning.

Interleaved thinking in the Claude API covers this need. It allows Claude to think between tool calls, including right after tool results come in. Without it, Claude replies to tool results with text only and does not think again until the next `user` message.

How she gets it depends on the thinking mode. With adaptive thinking, where Claude sets its thinking allocation dynamically, interleaving is automatic, and she can delete the fake messages. With manual extended thinking, only some models support it, so she needs to confirm support for her model. These thinking tokens count toward the context window and are billed as output tokens.